`switch` and `none` are two subcommands of the `matter-workspace` skill in Anthropic's litigation-legal plugin, and both edit the `Active matter:` line in the practice-level CLAUDE.md, the plugin's practice profile.

```
/litigation-legal:matter-workspace switch <slug>
/litigation-legal:matter-workspace none
```

`switch` updates that line so the matter named by the slug becomes active. `none` detaches from any matter by setting the line to `none — practice-level context only`.